"Device and browser" is one of the fields that Claude displays for each active session, meaning each device or browser currently logged in to the account. The field names the browser together with the operating system used for that session, for example "Chrome on macOS". It appears in the Active sessions section under Settings > Account.